`--base-dir` is a flag of `claude self-hosted-runner`, the Claude Code subcommand (v2.1.224 or later) that runs sessions for a self-hosted environment, in public beta on Team and Enterprise plans. It takes an absolute path that the runner can write to or create. The runner creates the directory at startup, then checks out repositories and makes per-session directories beneath it. Dedicate the directory to the runner, and don't use your home directory or a directory holding your own clones. Whatever sits at `<base-dir>/<repo-owner>/<repo>` is treated as the runner's clone, which it can reset and whose files it can overwrite or delete.